**Bundling output, input and score for one case**

Each evaluated case needs a record that keeps Claude's answer together with the test definition that produced it and the grade it earned. A Python dictionary with the keys `output`, `test_case` and `score` holds those three things. In Claude Academy's "Claude with Amazon Bedrock" course, the function that obtains the answer through `run_prompt` (which sends the filled-in prompt to Claude), assigns the score and builds this dictionary is `run_test_case`. Its score of 10 is a placeholder until graders are written.

```python
def run_test_case(test_case):
    """Calls run_prompt, then grades the result"""
    output = run_prompt(test_case)

    # TODO - Grading
    score = 10

    return {
        "output": output,
        "test_case": test_case,
        "score": score
    }
```